Where on the page are the headline numbers, and where is the to-do list? A landscaping contractor asks this before his first month-end run, because he plans to look at the results quickly between site visits.

The close-month skill in Anthropic's Small Business plugin fixes the layout of the HTML artifact, the single page Claude renders for the merged close. Three figures appear as stat tiles: revenue, margin percent, and the midpoint of the 30-day cash forecast. Each tile carries its comparison as a context line, so the number is shown next to what it is measured against. The 30/60/90-day forecast gets its own panel. An open-items checklist closes the page. The contractor can read the three tiles for the month's result, check the panel for the cash outlook, and go to the bottom for what is still outstanding.